"Building effective human-agent teams (beta)" is a Claude Academy course, labeled beta, with 5 lessons and 1 quiz and a length of 45 minutes. It explores the benefits of moving from single-player to multiplayer AI, and it teaches how to prepare a team for that shift.